**Keeping the API endpoint from being exposed by a forgotten setting**

An operator who skips the egress settings should not end up with a reachable API endpoint, so the `cma-sandboxes` Helm chart in anthropics/anthropic-cli blocks the install in that situation. There are two ways past the block. You can fill in `egress.clusterCIDRs`, or you can set `egress.clusterIsPrivate` to true. With the first empty and the second not true, installation is refused.